**Q: I'm new to Claude Code. Auto mode blocked Claude from replacing a data file, with the reason `[Destructive or Unwanted Actions]`. I only need it done this once. Do I have to edit a settings file?**

No settings change is needed for a single call. First read the blocked call to confirm it's what you meant. Then send Claude a message telling it to do it, naming both the action and its target, for example: "overwrite `data/seed.json`". That instruction gives auto mode's classifier, which reviews Claude's tool calls in place of routine permission prompts, the context it lacked.

This approach covers that call only. If the action turns out to be routine, describe it in an `autoMode.allow` entry instead, and put a destination you trust in `autoMode.environment`.